A person who finds a security vulnerability in Anthropic's Rust SDK should not describe it in a public GitHub issue. Anthropic asks instead that the discovery be reported responsibly. This rule comes from SECURITY.md, the security policy kept in the GitHub repository anthropics/anthropic-sdk-rust, which is the home of the Anthropic SDK for Rust.